**Telling user actions from Anthropic actions in Claude for Government audit events**

Some audit events name no individual. Initial provisioning is one case: Anthropic personnel or systems carry it out on the organization's behalf, and the event is marked `anthropic_actor` without identifying a person. Actions that someone takes through the product or the admin portal are marked `user_actor` instead. To separate the two groups in events from the Claude for Government Compliance API, read the `type` field of the `actor` object.